**Q: Ran `ant apply` on my agent files. Where are the IDs?**

Look in `claude-lock.json`. Once `ant apply`, the `ant` CLI command that manages Claude Managed Agents resources as repository files, has run, that file is where you read IDs such as those of your agent and environment. Entries sit under `resources`. Every entry is named after the file it came from, for example `./agents/summarizer.md`, and carries an `id` field. Find the entry for your agent and the entry for your environment, then use the two `id` values when you create a session:

```bash
ant beta:sessions create \
  --agent agent_011CYm1BLqPXpQRk5khsSXrs \
  --environment-id env_01595EKxaaTTGwwY3kyXdtbs \
  --title "Summarization task"
```